**Q: Twelve tools, and a typical turn touches one or two. Too small for tool search?**

Twelve is enough. The guideline for Claude API agents is to add tool search once you have 10 or more tools, or once baseline context usage (what definitions occupy upfront) becomes noticeable. Either condition is a reason to add it.

Your usage pattern suits it as well. Tool search fits when most tools aren't needed on every turn: definitions marked `defer_loading: true` stay out of the context window until Claude looks them up through a tool search tool. Each lookup costs one extra turn of latency. An agent that needs most of its tools on every turn is a weaker match.